An Anthropic SDK's major version determines which Claude API version its requests use: the one that was current when that major version was released. For an SDK user, adopting API version `2026-10-21` therefore means upgrading the SDK to the first version that uses it. In Python, for example, that is version 2.0.0 of the `anthropic` package. One exception applies on Amazon Bedrock, where calls to models numbered 4.6 or lower should remain on the SDK version in use today.